**Q: What checks should my MCP webhook receiver run? Also, if I reject old timestamps, won't I end up rejecting every late retry?**

SEP-3415, the MCP Events Extension (created 2026-10-05, Final), sets three checks for a webhook receiver. It MUST verify the signature before processing. It SHOULD reject any delivery whose `webhook-timestamp` header is more than 5 minutes old. It SHOULD deduplicate on the `webhook-id` header, which identifies the delivered message and not the upstream event.

Late retries survive the age check because the MCP server regenerates the timestamp and the signature for each attempt. What stays constant across attempts is `webhook-id`, which is how you recognize a repeat of a message you already handled. A signature or timestamp would be useless as a deduplication key, since both change on every retry.